Before the Claude Code Migration Kit was published, its prompts and scripts were tried on actual ports, among them a Python to TypeScript port and a C to Rust port. Anyone who wants evidence of that dogfooding, including the failures it exposed and the fixes those failures prompted, can find it in one document. That record is RUN-NOTES.md, kept in the GitHub repository anthropics/code-migration-kit-with-claude-code.